**"Send to Claude" checkbox in Claude Docs comments**

"Send to Claude" is a checkbox in the comment box of Claude Docs, the Claude feature for writing shared documents. It comes before the send button, and it's present where Claude is available in the doc. The checkbox starts selected. From then on it stays the way you last left it in that doc, so if you clear it while writing one comment, it's still cleared when you open the comment box in the same doc again.